An auction house wants written lot descriptions drawn from item photographs and decades of typed sale records. The developer isn't sure whether pictures can go in alongside the text, or how much of the archive one request can hold.

Claude Opus 4.8 (`claude-opus-4-8`, a legacy model that is still available) accepts both text and images as input. Its output is text, which fits lot descriptions; it won't hand back a retouched photo.

Its context window is 1M tokens. On the current tokenizer, which arrived with Claude Opus 4.7, that comes to roughly 555k words or about 2.5M Unicode characters. The character figure is convenient here, because the developer can count characters in the exported records for a first estimate. A text export of 1.2M characters would take roughly half the window.